Client code that attaches a repository to a session, or rotates that repository's access token, needs no separate set of requests for a self-hosted Claude Managed Agents server. The repository can be on any Git host that you have allowed, since the `github_repository` resource type covers them all. The requests to send are the ones described in the Claude Managed Agents guide named "Accessing GitHub".